Thinking is the Claude Platform feature that gives Claude room to reason about a problem before it writes its answer, much as a person uses scratch paper. It is available on every Claude model. Supported model IDs include `claude-opus-5-6`, `claude-sonnet-5-6`, `claude-haiku-5-5`, `claude-fable-5-2` and `claude-mythos-5-2`, along with earlier ones such as `claude-opus-4-5-20251101` and `claude-haiku-4-5-20251001`. Availability is universal, although the default setting and the accepted values of the `thinking` field vary from model to model.